**Q: What do I actually get by running Claude Managed Agents together with NVIDIA OpenShell?**

A: Anthropic names three abilities for customers who use the two together. They can limit what an agent can do, review what the agent did, and confirm that the limits are in place. Claude Managed Agents is Anthropic's suite of APIs for building and deploying agents, and it holds the agent's credentials in a vault so that the agent never sees them. NVIDIA OpenShell is open source software designed to control what the agent can execute and reach while it works. Anthropic made the claim in its September 28, 2026 post on its collaboration with NVIDIA.